# From setup to a month of use: a litigation-legal timeline

This sequence shows what the `cold-start-interview` skill, in the litigation-legal plugin of Anthropic's claude-for-legal repository, lays out for a new user. The skill interviews a lawyer and writes a configuration file known as the practice profile.

**During the interview.** Claude is under instruction to ask before reading the user's personal `~/CLAUDE.md` or other ambient context.

**At the close of setup.** Claude is to tell the user that the profile is at `~/.claude/plugins/config/claude-for-legal/litigation-legal/CLAUDE.md`, that it is plain text open to reading and direct editing, and that every answer given can be changed. The skill's closing note claims that ten minutes of setup yields a working profile.

**Before the first matter.** The user is told to connect a research tool: in Cowork under Settings → Connectors, and in Claude Code by authorizing when a skill prompts for it. Without a tool, Claude is to flag all citations as unverified. With one, it is to check them against a current database.

**As work comes in.** The closing note says the profile learns with use. An output that feels off usually points to a position to tune, and the output will say which. The skill reports that in-house counsel most often revise the severity × likelihood thresholds and the outside counsel bench. Firm associates most often revise the case theory, especially the pivot fact, and the house brief style extracted from the seed brief.

**After a month.** By the note's own claim, the profile then "reads like you wrote it yourself."